To spot bad nights, a script at a library e-book service downloads the entire history of its catalog-tagging agent's recurring job and then loops over it, discarding everything that went fine.

The API can do the discarding. In Claude Managed Agents (beta), a scheduled deployment runs an agent on a cron schedule, and each trigger attempt leaves a `deployment_run` record. ListDeploymentRuns returns the records for one deployment, and `has_error=true` narrows them to failures:

```
GET /v1/deployment_runs?deployment_id={deployment_id}&has_error=true
anthropic-beta: managed-agents-2026-04-01
```

Omitting `has_error=true` lists the deployment's runs without that filter. The response is paginated, so the script must not treat one page as the full result. Each failed run shows an `error.type`, such as `agent_archived_error`. The Python SDK offers `client.beta.deployment_runs.list`, and the TypeScript SDK names it `client.beta.deploymentRuns.list`.